**Sentry's 14-day default and longer time ranges**

Fourteen days is the window most Sentry REST API endpoints apply by default. A different relative window, such as `1h`, `24h` or `90d`, is set with `statsPeriod`, but that parameter has a cap. To query a range longer than the cap allows, send ISO-8601 values in `start` and `end`, and leave `statsPeriod` out, because the two cannot be combined. This guidance comes from the sentry-api skill in Anthropic's claude-tag-plugins repository.